**The `Query` object**

`Query` is the interface that the `query()` function returns in the TypeScript Agent SDK (`@anthropic-ai/claude-agent-sdk`). It is declared as `interface Query extends AsyncGenerator<SDKMessage, void>`, so iterating over it yields `SDKMessage` values. The same object carries methods for controlling and inspecting the session, such as `setModel()`, `supportedModels()` and `close()`.

```typescript
import { query } from "@anthropic-ai/claude-agent-sdk";

for await (const message of query({ prompt: "Hello" })) {
  console.log(message);
}
```